Knitters using a pattern-help app ask many follow-up questions about one sweater. Its developer has two wishes: tidy the pattern text that the lookup function returns, and have that long text cached for later turns.

One capability of the Claude SDK tool runner (beta), the helper that runs tools and loops on Claude's behalf, covers both: modifying tool results before they go back to Claude. An edit can transform the output. It can also attach metadata such as `cache_control`, which enables prompt caching on the result. In Python, on a `tool_result` block:

```python
block["cache_control"] = {"type": "ephemeral"}
```

Check the language first. The Python and TypeScript runners hand over the results for editing. The C# runner does not currently support such edits. The Go runner cannot change the outer `tool_result` block, although a Go handler can set `cache_control` on the inner content blocks it returns.